**`index.query` with `top_k=3` and `include_metadata=True`**

`index.query` searches the Pinecone index with one keyword's embedding in the Claude Cookbook's Pinecone RAG tutorial (February 18, 2024, Python, written for claude-2.1). Its `vector` argument receives `query_embed.embeddings`, the Voyage AI embedding of the keyword. Setting `top_k=3` limits the response to the 3 most relevant matches for that keyword, and `include_metadata=True` returns the metadata stored with each match, which is where the product description text is kept.

```python
search_results = index.query(vector=query_embed.embeddings, top_k=3, include_metadata=True)
```